**`01-guided-demo` and `02-breakouts` compared**

`01-guided-demo` and `02-breakouts` are two parts of Anthropic's Agent SDK workshop (`anthropics/agent-sdk-workshop`), and they ask different things of you. The guided demo is a tour, in which you flip a switch and watch what happens. The breakouts work like Lego assembly. You receive a box of pre-built components, meaning tools and sub-agents, and you assemble your own agent by deciding which ones to combine and how to instruct it.